**Pre-launch checklist: delivering media made with Claude's code execution tool (Claude API)**

Work through these items before shipping a feature that hands users files Claude generated in the sandbox.

**Delivery**

- [ ] The prompt tells Claude to copy each required file into `$OUTPUT_DIR`, the per-command directory whose top-level files are returned, and to list it in that same command:

```bash
python /tmp/make_report.py && cp /tmp/report.pdf "$OUTPUT_DIR/" && ls "$OUTPUT_DIR"
```

The tool description already points Claude to `$OUTPUT_DIR`, but Claude doesn't receive the result's `content` list of captured files. The `ls` output is the confirmation.

**Signing expectations**

- [ ] Tests expect a C2PA Content Credential only on supported formats downloaded through the Files API. These include the images PNG, JPEG, GIF, WebP, TIFF, HEIC, AVIF and SVG, the videos MP4 and MOV, and the audio formats MP3, WAV, FLAC and M4A.
- [ ] Tests expect none on text files, PDFs or office documents, which signing doesn't support. The `report.pdf` above arrives unsigned.
- [ ] User uploads are treated as unchanged. They're stored as-is, including credentials they already had.

**Integrity checks**

- [ ] No check requires a signed download to match the container copy. The embedded manifest adds a few kilobytes, which alters size and checksum.

**Help text**

- [ ] The product describes the credential accurately: a cryptographically signed manifest in the file's metadata, with Anthropic as issuer, a timestamp, and the action description "Claude provided this file at the request of a user and may have created or modified the file contents."
- [ ] Nothing relies on the manifest to identify your company or a request, since it records nothing about the developer, organization or request.